A CTO has agreed to put her name on the Claude Code launch, and her chief of staff starts padding the draft with feature lists, troubleshooting tips and answers to likely questions. It soon runs past a page.

The executive-sponsor variant in the Claude Code communications kit goes the other way. It is deliberately stripped to one ask: ten minutes to install Claude Code and run it on one real task, with no feature tour and no FAQ. The message tells engineers to download Claude Desktop, sign in with the company account and open the Code tab, or use the terminal:

```
curl -fsSL https://claude.ai/install.sh | bash
cd <your-repo>
claude
```

They then hand it one real task, such as a bug they have been putting off. The executive's job is to make the ask land that day; the standard announcement and the `#claude-code` channel handle the how.